Month-end has arrived at a marketing agency, and the operations lead notices that a campaign's Claude cost looks low. The team spent much of the month in Claude Design and asking Claude questions in Slack.

That gap is expected. Project tags in Claude Enterprise label spend with codes such as a charge code, but they don't apply everywhere. Excluded are:

- Claude Code on the web, except in projects on the new version (beta)
- Claude for Office
- Claude in Chrome
- Claude Design
- Claude in Slack and Microsoft Teams
- Claude Meetings
- Artifacts
- Voice mode
- The Claude API or the Claude Console
- Claude Code through Amazon Bedrock, Google Cloud Vertex AI, a gateway, or an API key

The campaign's design and Slack work therefore isn't counted under its tag. The same would hold for a developer at the agency running Claude Code with an API key.